# Briefing: What Claude for Financial Advisors Connects To

**Subject.** Anthropic has released Claude for Financial Advisors, a set of connectors and workflow skills. Its stated purpose is to help with research, preparation and documentation, the tasks that keep advisors from client-facing work. A connector is a link that lets Claude access a provider's system.

**Coverage.** The new connectors span six kinds of tools that advisors rely on: the CRM (customer relationship management system), the custodian, portfolio reporting, financial planning software, estate tools and meeting capture.

**Custodial data.** The Charles Schwab connector links Claude to Schwab Advisor Services custodial data. The data includes:

- balances
- positions
- transactions
- cost basis
- alerts
- money-movement status

Anthropic names three uses for it: reviewing client information, seeing which clients need attention and preparing for reviews.

**Reporting and CRM.** Orion's connector covers two of the six categories at once, since it brings both portfolio reporting and Redtail CRM insights into Claude. It is meant for household reviews, opportunity analysis, meeting prep and follow-up.

**Books of business.** Through the Flourish connector, Claude reaches a financial advisor's book of business. Advisors can then work with client information, check rates, manage invitations and prepare for client meetings, all within Claude.

**Overlap.** Each of these three connectors supports preparation from a different body of information. Schwab supplies custodial records for reviews, Orion supplies reporting and CRM insights for meeting prep, and Flourish supplies the book of business for client meetings. Of the three, Anthropic's descriptions mention follow-up only for Orion.